# Quiz: applying the `Workflow` tool's rules

These exercises use Anthropic's Python orchestration mode example for the Claude API, configured with `claude-opus-5-6`. Its custom `Workflow` tool splits a task into subtasks for parallel agents, and mid-conversation system messages, on models and platforms that support them, turn the mode on and off. Answer according to the tool's description.

1. No system message mentions the mode, and the user asks for a security review. Is `Workflow` allowed?
2. The mode is on, and the user asks for the same review without mentioning workflows. Should the model ask permission first?
3. A plan for a 300-line module lists thirty subtasks of ten lines each. What is wrong?
4. The first wave reports six bugs, and you doubt two of them. Which pattern applies?
5. All six bugs are real, but you suspect there is a seventh. Which pattern applies?

## Answers

1. No. The default is opt-in, which takes either an explicit user request for a workflow or a system message confirming the mode. The same holds after a system message switches the mode off.
2. No. Consent is standing while the mode is confirmed, so a workflow is the default for every substantive task. Solo work is reserved for conversational turns and trivial mechanical edits.
3. Two things. Subtasks should follow concerns, components or questions, such as input validation or error handling, and not line ranges. A focused review of that size also rarely calls for more than roughly ten; larger counts fit a broad audit of a big codebase.
4. Adversarial verification: a second wave of agents checks the first wave's findings against the source. Standing consent tells the model to lean toward it.
5. The completeness critic: one agent hunts for what the others missed.